MCP Task status checks are made by Anthropic's server until the task, a long-running MCP call in Claude Managed Agents (beta), ends. In some cases the server closes the call with an error result instead, and the work might still complete on the MCP server. A cancel request is sent when Anthropic's server ends the script, such as at an interrupt, or when the task asks for input, which a session can't give. None is sent when the call reaches its time limit, the MCP server rejects a status check, or status checks keep failing.